**We run several vehicles on AngelList. With AngelList MCP in Claude, am I going to have to sign in separately for each one?**

No. AngelList's listing in the Claude marketplace says you authenticate once, and that single authentication lets you query capital accounts, distributions and documents across every vehicle of the fund. The queries are prompts: you ask in Claude, and AngelList MCP, the service behind the AngelList plugin, answers from your AngelList data. A manager could, for example, ask about a distribution in one vehicle and then about a capital account in a different vehicle without logging in again between the two questions.